Marcus, a technical writer, types the command to add an extension to Claude Code and expects the usual page of details first. The install simply happens, and his open session picks up the new features unprompted.

Claude Code 2.1.339 changed plugin handling in this way. Typing the following now installs the plugin at user scope right away instead of opening the details screen:

```
/plugin install <name>@<marketplace>
```

Open sessions also load newly installed plugins on their own. They no longer ask first or wait for `/reload-plugins`.

One related change adds a question. If Marcus works on a plugin that is loaded from a local marketplace folder, edits to that plugin now ask first in both default mode and accept edits mode.